**Organization web search restrictions combine with the agent's lists**

The web search settings on the Claude Console's Capabilities page extend to `web_search` in Claude Managed Agents sessions (beta header `managed-agents-2026-04-01`). With organization domain restrictions in place, a result reaches the agent only if those restrictions and the agent's per-tool lists (`allowed_domains` or `blocked_domains`) both allow it. With web search disabled by an administrator, each `web_search` call hands the agent an error result. The session itself keeps running.